A cautious associate general counsel at a biotech company is trying a new way to log case developments and does not want a tool altering his records behind his back. The `/matter-update` skill in Anthropic's litigation-legal plugin (anthropics/claude-for-legal on GitHub) has a confirmation step that addresses this. Before anything is written, the skill tells Claude to show him two things: the entry it will append to the matter's `history.md` and the YAML diff, meaning the changes to `_log.yaml`, the portfolio log. It then asks:

> Here's what I'll append and update. Good to commit?

The skill lists silently changing the log among the things it does not do: every field change is shown to the user before the write. If his update shifts `next_deadline`, he sees that change before it lands.